**Can Claude actually do things in my Google Drive, or is it just a search tool? I'd like it to clean up some old folders.**

The Google Drive connector for Claude does more than search. It lets Claude look through your Drive, read the files it finds, and make changes there, such as creating, sharing, moving, or trashing a file.

Your cleanup plan may hit a limit, though. Google restricts what the connector can change, so Claude may be unable to rename, share, move, or trash a file that it didn't create itself. For older files that you or your colleagues made, do those changes directly in Google Drive. Claude can still help by finding and reading those files so you know what each one contains.